An IT administrator at an accounting firm is about to escalate a problem: the Zoom meeting embedded in a vendor's web portal fails for some staff in the office. He has already described the symptom and wants to know what evidence to attach.

The last step of the Meeting SDK triage intake covers this. The intake is part of the Zoom plugin, a partner-built Claude plugin in the anthropics/knowledge-work-plugins repository. It collects the minimal steps to reproduce the problem and the SDK logs, and it points to `general/references/sdk-logs-troubleshooting.md` for the logs.

Because this Zoom Meeting SDK issue is on the web, the step asks for more: the browser and OS, any console errors, and whether a corporate proxy or adblock is present. The administrator gathers those details from an affected machine and sends them with the shortest sequence of actions that triggers the failure.